Nobody at a slide-design software company has gotten around to agreeing to the program terms that Anthropic presented. Now a developer's list download returns a 404, and an administrator can't find a control in the Claude Console. The two problems were filed as separate tickets.

One cause can explain both. The company is setting up to offer Enterprise Frontier Safeguards (EFS) to its customers, and accepting the EFS terms matters in both places. Downloading the eligibility list needs the accepted terms along with approval to offer EFS. The Console's **EFS eligible** control depends on the accepted terms and on the user having the Organization Admin role.

The company accepts the terms, and the administrator checks her role. If both are in place and **EFS eligible** is still missing, she asks the Anthropic account team.